The finance lead at a landscaping-quote company would like Claude charges to appear on the Google Cloud bill starting next quarter. She asks engineering to "just relink" the Anthropic organization that the product already uses with the Claude API.

Claude Models on Google Cloud (Anthropic managed) fits the goal: it is the Claude API, run by Anthropic, with Google Cloud handling access and billing. Relinking isn't possible, though. An existing Anthropic organization can't be converted, including one used directly with the Claude API. Engineering creates a new organization through account setup and cuts workloads over to it.

The two organizations are independent and can serve traffic in parallel, so the team might move quote drafting first and follow-up emails a month later. Finance should expect two billing arrangements in the meantime, because the old organization keeps its current billing.